**We've been running scvi-tools on spatial transcriptomics samples for a while, and training on our newest one is crawling. Which settings should we change?**

Reduce `max_epochs` and increase `batch_size`. That is the solution given for slow training in the spatial deconvolution reference of the scvi-tools skill, part of Anthropic's bio-research plugin, and the cause it names is a large spatial dataset. In the skill's DestVI pipeline, the function `deconvolve_spatial`, the number of training epochs for the spatial model comes from the argument `max_epochs_spatial`, which defaults to 500 and is passed on as follows:

```python
spatial_model.train(max_epochs=max_epochs_spatial)
```

The same function trains the CondSCVI reference model for `max_epochs_ref` epochs, 200 by default. The troubleshooting table gives only the direction of each change and no target values.